From his laptop, a developer at a crop-monitoring company can reach the mail server without trouble. From the cluster that runs the company's self-hosted Claude Managed Agents server, alert emails go nowhere, and the server log has a line containing `i/o timeout`.

That text belongs to a group of three mail errors with the same remedy: `i/o timeout`, `connection refused`, and `lookup`. For any of them, he checks two things. First, `mail.host` and `mail.port` must hold the right values, so he rereads them for typos. Second, the Managed Agents server itself must be able to reach that host and port directly, which a successful test from a laptop does not prove. After the fix he restarts the server. The `check-mail` command also shows these messages.